A developer choosing OAuth scopes for Zoom Commerce files, catalog data, quotes or subscriptions will find only `:admin`-level options listed for them. Each one joins the prefix `zoom_commerce`, the action `read` or `write`, a resource name and the suffix `admin`, as in these two examples:

```
zoom_commerce:read:file:admin
zoom_commerce:write:quote:admin
```

That pattern holds across the Platform, Product Catalog, Quote and Subscription endpoint tables in `partner-built/zoom-plugin/skills/oauth/references/granular-scopes.md`, the granular scopes reference of the Zoom plugin's oauth skill in anthropics/knowledge-work-plugins.